Self-hosted Claude Managed Agents isn't open by default, and there are two paths depending on your situation. Without access, contact your Anthropic account team to request it. If you're a member of a Claude Console organization that has access already, sign in to the Claude Console at https://platform.claude.com and switch to that organization.